"If one subscriber does something bad, do we all go down?" The founder of a screenwriting app built on the Claude API asks this after a writer keeps pushing the assistant toward content that breaks Anthropic's rules. All subscribers' requests arrive under the app's organization.

User profiles on Claude Platform narrow what a safety enforcement action can hit. A user profile represents one end customer, meaning a person or company using Claude through the app. With a profile for each end customer, an Anthropic enforcement action such as a restriction or a ban can apply to that one profile instead of the whole organization. When it does, the other writers' requests are unaffected.

The founder creates each subscriber's profile once through `POST /v1/user_profiles` and sends its `uprof_` ID on every request made for that subscriber.